**Q: What actually comes with Variations & Personalization for Etsy? One connector and a few skills?**

That's right: one connector and six skills. The Variations & Personalization for Etsy plugin, listed in the Claude marketplace, includes a connector named Makebox, which connects to mcp.makebox.ai. The six skills are `add-personalization`, `add-variations`, `change-option-prices`, `check-options`, `option-photos` and `plan-options`. Each handles one task on Etsy: setting up buyer fields, adding choices like size or colour, editing price and stock, reviewing options for mistakes, linking photos to options, and planning how product choices should be organized.